# Decision guide: `--help`, the API reference or `--debug` for the `ant` CLI

A developer who uses `ant`, the command-line tool for the Claude API, has several ways to answer a question about a command. The right one depends on the question.

| Question | Where to look |
| --- | --- |
| Which API resources can the CLI reach? | `ant --help` |
| Which flags and parameters does this subcommand take? | The subcommand with `--help` appended |
| What are an endpoint's request fields and response schema? | The API reference |
| What was actually sent and received? | The command with `--debug` added |

Choose `ant --help` when you don't yet know a resource's name. It prints the resource list locally. Every resource that the CLI exposes also has documentation in the API reference, so a name found in the terminal can be followed up there.

Reach for subcommand help once you know the command and need its options. For example, `ant files upload --help` shows the flags and parameters of the upload command.

Turn to `--debug` when the question concerns one real run. It prints the exact HTTP request and response, with headers and body, to stderr. It also reveals headers that the CLI adds by itself. Suppose you wonder whether listing agents, a beta resource, needs a beta header from you:

```bash
ant --debug beta:agents list
```

The trace includes `Anthropic-Beta: managed-agents-2026-04-01`, although the command line never mentions it, so no beta header has to be passed by hand.